**An internal wiki lists Claude features that Bedrock doesn't offer. Should I apply that list to our Claude Platform on AWS project too?**

Don't. Amazon Bedrock's feature-availability limits don't carry over. Anthropic operates Claude Platform on AWS, and you use it as first-party, though individual features can have their own availability exceptions. For Managed Agents, three things differ:

1. A session runs autonomously, without user events, for at most 6 hours before it needs reauthentication. Any user-role event continues it.
2. Sessions on self-hosted environments cannot attach memory stores, while cloud environments can.
3. Self-hosted workers authenticate with IAM/SigV4 or an AWS-Console API key plus the `AnthropicSelfHostedEnvironmentAccess` managed policy. Console-generated environment keys don't work against the AWS endpoint.